**Writing a dispatcher for Claude API responses and I want every branch covered. What are all the possible finish states?**

Branch on the response's `stop_reason` field, which says why the model stopped generating. In the Python SDK it is `response.stop_reason`, and it has seven values:

| Value | Meaning and action |
|---|---|
| `end_turn` | The response finished naturally. |
| `max_tokens` | The `max_tokens` limit was hit; raise it or use streaming. |
| `stop_sequence` | A custom stop sequence was hit. |
| `tool_use` | Claude wants a tool call; execute it and continue. |
| `pause_turn` | The model paused and can be resumed (agentic flows). |
| `refusal` | Claude refused for safety reasons; check `stop_details`. |
| `schema_enforcement_failed` | Output never matched your schema; discard it and run no tools. |

Older dispatchers written around only a few of these values need the remaining branches added.